**I created a Managed Agents session and nothing is happening. Shouldn't it start?**

The create call succeeded and gave me a session ID. I passed an agent and an environment, and I expected a container to boot and the agent to get going right away.

**Answer:** Creating a session in Claude Managed Agents (beta) does not by itself start work, and it does not provision the sandbox, which is the container where tools execute. When you create a session without `initial_events`, it is only registered. The sandbox comes up later, when the session first needs it.

`initial_events` is how you seed a session with events at creation. Since you left it out, the inactivity you see is normal. Attached resources such as files and repositories are still resolved during the create call, even though no sandbox has been provisioned yet.